# Case Study: Large Files and the Claude Code Transcript

Consider a developer on Claude Code 2.1.299 whose session involves several PDF specifications and one very long text log. The session transcript is the file in which Claude Code records the conversation. Three changes from October 2026 shape what happens.

The PDFs come first. The developer brings them in with `@` mentions. Until version 2.1.299 (October 14, 2026), the bytes of @-mentioned PDFs were kept in the session transcript. That release stopped keeping them there, which improved both memory use and disk use.

The log is next. It exceeds the Read tool's usual size limits, and the task calls for all of it. Version 2.1.296 (October 9, 2026) added `allow_large` as an option of the Read tool for this situation. Claude can use it to read a text file past those limits in one call, provided that it needs the entire file and the context has room. The option was described for text files, so it concerns the log and is separate from the PDF change.

Last comes the transcript file itself, which has grown large. The developer uses `CLAUDE_CODE_TRANSCRIPT_LOCAL_GC` and notices that the file was left alone. Version 2.1.296 explains this: it improved the behavior so that a large transcript is no longer rewritten when under 10% of it would be freed. For a 200 MB transcript, a rewrite that would recover only 15 MB (7.5%) is skipped.